If only `ANTHROPIC_FOUNDRY_RESOURCE` is exported, the Anthropic CLI (`ant`) will not choose Microsoft Foundry, because that variable alone is not a selector. To have `ant` pick Foundry, run version 2.6.0 or newer with no higher-priority credential matching first, and supply the `--foundry-resource` flag, `ANTHROPIC_FOUNDRY_API_KEY`, or `ANTHROPIC_FOUNDRY_AUTH_TOKEN`.